So that a real secret leaves only over a verified TLS connection, Anthropic Sandbox Runtime (srt) makes `network.tlsTerminate` a precondition for masking credentials, the mode in which a sandboxed command sees a placeholder and the proxy puts the true value back on the way out. The opt-out from that precondition is `credentials.allowPlaintextInject`. A file configured for masking on macOS is denied to the command, because Linux is the one platform on which srt masks files.